Behind a load balancer, a wedding-seating planner's support bot answers each chat turn from whichever worker is free. Turn one moves into a project folder; turn two, handled elsewhere, starts from a different directory. The developer expected the Claude API to remember the location.

The bot uses the bash tool (`bash_20250124`), a client tool: Claude requests commands and the application executes them. Bash session state is client-side, and maintaining the shell session between turns is the application's responsibility. The application keeps one bash process alive across tool calls, so the working directory, environment variables and created files remain for the next command:

```python
commands = [
    "cd /tmp",
    "echo 'Hello' > test.txt",
    "cat test.txt",  # The session is still in /tmp
]
```

For this bot, every turn of a conversation has to send its commands to that conversation's same running process.